**Architecture decision record: where our user profiles live**

**Context.** Our document-search product runs on Claude Platform on AWS, and we are adding Claude Models on Google Cloud as a second route. We have no end customers on the Claude API. User profiles attribute each request to an end customer, so we need to choose the organization that creates them.

**Constraints.** The answer depends on the Google Cloud offering. Claude Models on Google Cloud (Anthropic managed) holds profiles in our organization on that platform. Like Claude Platform on AWS, it needs no link when that same organization created the profiles. Claude Models on Google Cloud (Google managed), the offering we chose, needs the profiles created elsewhere, with each sending Google Cloud project linked to the creating organization.

**Options for Google managed.**

1. An organization on the Claude API.
2. Our organization on Claude Platform on AWS. It can stand in for a Claude API organization for Google managed traffic and for Amazon Bedrock.

**Decision.** Option 2. Our Claude Platform on AWS traffic then uses profiles from its own organization, with nothing to link.

**Consequences.**

- Profile management calls use the Claude Platform on AWS base URL and authentication, from a principal that has the user profile IAM actions.
- Every Google Cloud project that sends IDs gets linked to this organization.
- User profiles on Claude Platform on AWS don't always report restrictions or bans, so support tooling must not treat the enforcement fields as complete.
- We can't unlink a project ourselves. Moving one means contacting our Anthropic account team.